One morning, every question that a bakery chain's managers put to Claude about flour stock came back as a failed request. The developer had a single calendar entry labeled "renew the connection," and its date was months off.

A single date can't cover an MCP tunnel in Claude Enterprise. Requests through the tunnel fail when any one of three credentials of the tunnel stack expires:

- the connect token
- the server certificate
- the certificate authority (CA)

Each tunnel credential needs a reminder of its own. Where each date is found, and what to do before it, depends on the certificate option the install uses: setup token, your own CA, or your own server certificate. The developer first confirms the bakery's option and then replaces the lone calendar entry with one reminder per credential.